**Why `1.10` stays `"1.10"` in an MCP Inspector CLI tool call**

A version like `1.10` or a postal code like `10001` looks numeric, yet it reaches the tool as the string `"1.10"` or `"10001"` when the tool's input schema declares that property `"type": "string"`. Properties typed `array`, `object`, `boolean`, `integer` or `number` go through JSON parsing, which turns `count=1` into `1`. Text that can't be parsed into the declared type stops the command with exit `1`, a usage error that names the key. These rules govern the `--tool-arg` flag, which the MCP Inspector CLI (`mcp-inspector --cli`) uses for `--method tools/call` arguments.

```bash
--tool-arg version=1.10   # string property: "1.10"
```